**Decision guide: picking a paid channel with the campaign-plan skill**

The campaign-plan skill in Anthropic's marketing plugin says to choose channels by where the audience is, not where the marketer is most comfortable.

**First, describe the audience.** The skill uses demographics (role or title, seniority, company size, industry), psychographics (motivations, pain points, goals, objections), behavior (where they consume content, how they buy, past engagement) and buying stage (unaware of the problem, researching solutions, ready to buy).

**Next, answer five questions.** Where does the audience spend time? Which buying stage is targeted, and does it call for awareness or conversion channels? What is the budget, given that paid channels require spend while owned and earned ones require time? Which content assets exist or can be produced? What has worked before, according to historical data if available?

**Then match the need to a paid channel.**

- For high-intent lead capture, the skill points to search ads (SEM), at medium effort. Track cost per click (CPC), click-through rate (CTR), conversion rate and cost per acquisition (CPA).
- For awareness, retargeting or lead generation, social ads fit, also at medium effort. Track cost per thousand impressions (CPM), CPC, CTR, CPA and return on ad spend (ROAS).
- For awareness or retargeting at low-medium effort, display/programmatic applies. Track impressions, CPM and view-through conversions.
- For thought leadership or lead generation, sponsored content is the medium-effort choice. Track engagement, leads and cost per lead.
- For relationship building and brand, events and sponsorships apply, at high effort. Track leads, meetings and pipeline influenced.